A nurse at a regional hospital begins a leave of absence on Monday. The employment attorney already has a dozen other leaves open and worries that a date will slip past while she is in trial.

Leave management in the employment-legal plugin of Anthropic's Claude for Legal has three parts. To record the nurse's absence she runs `/employment-legal:log-leave`, which adds a new leave to the leave register. When she wants to look for approaching dates herself, she runs `/employment-legal:leave-tracker`, which checks open leaves for deadline alerts. The third part needs no typed command: a scheduled agent, also named leave-tracker, monitors open leaves with hard deadlines every week. The name leave-tracker therefore refers both to a slash command and to a weekly agent.